A real estate agent wants a three-part video introducing a new neighborhood, with a different camera angle in each part. He asks how to avoid a result in which the presenter's face subtly changes between cuts.

The UGC video pipeline in the QuickDesign skill, from the quickdesign plugin in anthropics/claude-plugins-community, builds a check in at the still-image stage. Angle-shifted reference images for later segments are made by editing the original with the image model nano-banana-2, and each one then goes to the video model Seedance 2.0 R2V (reference-to-video).

The pipeline tells Claude to verify that the edited image preserves the person's identity before submitting the video segment. If the face drifted, the edit is to be re-generated. The pipeline warns against skipping this check, because nano-banana-2 occasionally drifts the face on hard angle changes. For the agent, a drifted side profile gets redone before it is sent to Seedance.